A clear definition of success criteria, ways to empirically test against them, and a first draft prompt to improve should all exist before work on a Claude prompt begins. Broader implementation steps are a different subject: an answer that listed scoping use cases, designing integrations and preparing data was marked incorrect by Claude 3.5 Sonnet, the judge in the recorded evaluation of the July 2024 Claude Cookbook retrieval augmented generation (RAG) guide. That guide's reference answer gives the three items as Anthropic's recommended preparation for prompt engineering.